**Reviewing a colleague's Go code for Claude Managed Agents, I found `MaxIdle: anthropic.Ptr(time.Duration(0))`. Won't a zero duration make the runner quit immediately?**

It means the opposite. In `anthropic.SessionToolRunnerOptions`, that value gives the session tool runner no idle timeout. The runner is the Anthropic Go SDK helper that executes allowed custom tool calls for a session, sends their results and reconnects.

```go
runner := client.Beta.Sessions.Events.NewToolRunner(runCtx, session.ID, anthropic.SessionToolRunnerOptions{
    Tools:   []anthropic.BetaTool{runTests},
    MaxIdle: anthropic.Ptr(time.Duration(0)), // no idle timeout
})
defer runner.Close()
```

In the usual setup, what stops the runner is `runCtx`: it comes from `context.WithCancel(ctx)`, and your event-following goroutine cancels it on return. Keep the SDK current as well, because an older runner can run a denied call.